Grace, an engineering director at a game studio, asks her administrator for a list of how much each of her twelve developers spent on the Claude API last month. The administrator searches the reports for a per-person filter and finds none.

That filter doesn't exist: in the Claude Console it is currently not possible to break down usage or cost by individual users. The limit applies to both reports. What the administrator can offer is the breakdowns that the pages do support. The Usage page (platform.claude.com/usage) filters by Workspace, model, month or day, and API key. The Cost page (platform.claude.com/cost) filters by Workspace, model, and month. He tells Grace that no per-developer figure is available and exports a CSV of last month's costs for the team's Workspace. These reports are visible to the Developer, Billing, and Admin roles.